Before a customer call, the founder of a team-planning startup struggles to explain why his company ships two things for Claude: one that connects it to the product and one that tells it how the work gets done. Prospects keep asking whether they need both.

The first is an MCP server and the second is a set of skills. Anthropic's "The Complete Guide to Building Skills for Claude" advises highlighting the "MCP + skills" story when positioning a skill, and gives this example pitch:

"Our MCP server gives Claude access to your Linear projects. Our skills teach Claude your team's sprint planning workflow. Together, they enable AI-powered project management."

The pitch has three parts: what the MCP server gives access to, what workflow the skills teach, and what the two enable together. The founder fills in each part for his own product.